**Q: New to this. How does the commit command in claude-agent-sdk-python show Claude what I've changed?**

The `.claude/commands/commit.md` file in that repository has a Context section that pulls in repository state. Each line uses an exclamation mark followed by a shell command in backticks:

```
- Current git status: !`git status`
- Current git diff (staged and unstaged changes): !`git diff HEAD`
- Current branch: !`git branch --show-current`
- Recent commits: !`git log --oneline -10`
```

Four pieces of information come in this way. `git status` supplies the current status, `git diff HEAD` covers both staged and unstaged changes, `git branch --show-current` gives the branch you are on, and `git log --oneline -10` provides the recent commits.